A data analyst at a ticketing company had a pile of production traces and two questions: which subagents do most of the work, and does the eval cover the combinations that occur in real traffic?

The single-agent-loop skill in Anthropic's single-agent-loop-kit ships scripts for both. They are plain Python 3 with no dependencies, and `--help` gives the details.

```text
scripts/coupling_map.py traces.jsonl
scripts/chain_coverage.py <traces> <flow dir> baseline
```

`coupling_map.py` shows which subagents carry the traffic and which ones always run together. `chain_coverage.py` lists every set of agents that run together in production, called a chain, with the eval tasks that cover it, and it fails when a chain has none. The flow dir is the folder with one subfolder per variant.